Whenever a new claim lands in the queue, Mei's service should put an agent to work on it right away and label the job so that adjusters recognize it. She would like one request to do all of this.

Create Session in Managed Agents on Amazon Bedrock (beta, `POST /anthropic/v1/sessions`) takes all of it in one body:

```json
{
  "agent": "agent_011CZkYpogX7uDKUyvBTophP",
  "environment_id": "arn:aws:bedrock-agentcore:us-east-1:111122223333:runtime/example-sandbox-a1b2c3d4e5",
  "execution_identity": {"role_arn": "arn:aws:iam::111122223333:role/ExampleRole", "type": "aws_role"},
  "initial_events": [{"type": "user.message", "content": [{"type": "text", "text": "Summarize claim 2291."}]}],
  "title": "Claim 2291"
}
```

The `agent` ID string pins the agent's latest version for the session. `environment_id` is the ARN of the sandbox where built-in tools run, and `execution_identity` is the IAM role the session runs as. `initial_events` carries the first message, and `title` is the readable label. In a session with no S3 resource and no S3 skills folder, a request with `initial_events` can wait for the sandbox and fail if it does not start.